An email-drafting product sends conversations to whichever model its router picks. When a thread leaves Claude Fable 5.2, nothing errors, and the developer wants to see what happened to the earlier reasoning and whether it was charged.

Any move from Claude Fable 5.2 to another model behaves alike, whether it comes from a router switch, a client-side retry, or a fallback after a classifier refusal. The API removes the `thinking` blocks that the new model can't read, completes the request, and doesn't bill the dropped input tokens.

For visibility, send the `thinking-binding-controls-2026-08-01` beta header. With it, `input_transformations` has an entry for every dropped block, marked `reason: "model_binding_mismatch"`. Logging those entries lets the developer tell which threads lost Claude Fable 5.2's reasoning at a handoff, including a handoff to Claude Fable 5.